"The ID came from the server, so why is my approval rejected?" A developer of a laundromat chain's machine-servicing app approves a helper agent's actions the instant she learns it is waiting, and some approvals come back as 400 errors.

The cause is event order in Claude Managed Agents (beta). On the primary stream, a subagent's `session.thread_status_idle` event lists pending calls in `stop_reason.event_ids`. It can show up before the `agent.tool_use`, `agent.mcp_tool_use` or `agent.custom_tool_use` events that those IDs refer to. A `user.tool_confirmation` sent for a call whose event hasn't arrived yet can fail with a 400 error, even though the ID is in the list.

Her fix is to change the trigger. She confirms each call when its own event reaches the primary stream with an `evaluated_permission` value of `ask`.